Only one workload in a film festival's EKS cluster, the program-notes writer, should be able to reach Claude. To write a matching rule, its developer needs to know what the pod's token says about itself.

Workload Identity Federation for the Claude API can use a projected service-account token, a JSON Web Token (JWT) signed by the cluster's OIDC issuer. Its claims look like this:

```json
{
  "iss": "https://oidc.eks.us-west-2.amazonaws.com/id/6FA42E7BFDE8549CB...",
  "sub": "system:serviceaccount:inference:inference-worker",
  "aud": ["https://api.anthropic.com"],
  "kubernetes.io": {
    "namespace": "inference",
    "serviceaccount": { "name": "inference-worker", "uid": "..." }
  },
  "exp": 1775524120,
  "iat": 1775523520,
  "jti": "..."
}
```

`iss` is the cluster's issuer URL. `sub` follows the Kubernetes convention `system:serviceaccount:<namespace>:<service-account-name>`. The `serviceAccountToken` projection sets `aud` to `https://api.anthropic.com`. The `kubernetes.io` claim repeats the namespace and adds the service account's name and uid, next to `exp`, `iat` and `jti`. The federation rule matches the `sub` value through `subject_prefix`, together with the Anthropic audience.